A volunteer named Olu runs a community book club's website, a handful of hand-written HTML pages with no bundler or npm setup. He wants to add a video room without changing how the site is built.

The Zoom Video SDK UI Toolkit, Zoom's prebuilt video interface, can be loaded from a CDN with no build step. The Zoom plugin's `ui-toolkit/web` skill loads a stylesheet and a script from `https://source.zoom.us/uitoolkit/2.3.5-1/`, takes the toolkit from `window.UIToolkit`, and joins:

```html
<link rel="stylesheet" href="https://source.zoom.us/uitoolkit/2.3.5-1/videosdk-zoom-ui-toolkit.css" />
<script src="https://source.zoom.us/uitoolkit/2.3.5-1/videosdk-zoom-ui-toolkit.min.umd.js"></script>

<div id="sessionContainer"></div>

<script>
  const uitoolkit = window.UIToolkit;
  
  uitoolkit.joinSession(document.getElementById('sessionContainer'), {
    videoSDKJWT: 'your_jwt',
    sessionName: 'my-session',
    userName: 'User',
    features: ['video', 'audio', 'chat']
  });
</script>
```

The config carries `videoSDKJWT`, `sessionName`, `userName` and `features`. Olu still needs a server to generate the JWT, the signed join token, because the skill says the SDK secret must never be exposed client-side.